Moving from a paper to the genes, protein sequences or nucleotide sequences tied to it is a matter of asking Claude for the connection, as in "Are there any nucleotide sequences linked to this study?" Claude can then surface related data from NCBI databases such as Gene, Protein and Nucleotide, and it can look for similar studies across NCBI databases too. The tool doing this is the PubMed connector, although its main sources remain PubMed and PubMed Central.